To mark someone as host in a Zoom Video SDK token, the payload sets `role_type` to 1; a participant gets 0. The session or topic name belongs in `tpc`, and the Video SDK Key in `app_key`. Two Unix timestamps record time: the moment of issue is `iat` and the expiration is `exp`. A constant 1 goes in `version`. All six are required, whereas identifying the user through `user_identity` is optional. The JWT payload table with these rules is in `ui-toolkit/web`, the Zoom plugin's skill for the Zoom Video SDK UI Toolkit.